"Can I skip the library and just read the response body?" asks the maintainer of a text editor plugin that should show Claude's rewrite suggestions as they form.

That is possible with the Claude Messages API: setting `"stream": true` returns server-sent events. Anthropic advises using the client SDKs for streaming, and a direct integration has to handle the events on its own, in this order:

1. `message_start`
2. For each content block, of which there can be several: `content_block_start`, potentially multiple `content_block_delta` events, and `content_block_stop`
3. One or more `message_delta` events
4. `message_stop`

The plugin should also tolerate `ping` events anywhere in the response, `error` events, and event types it doesn't know. One platform differs: Amazon Bedrock's `bedrock-runtime` endpoint does not stream plain server-sent events.